**`attack-surface-patches/` and `PATCHES.md`**

`attack-surface-patches/` is the folder that holds the patches written by an attack surface analysis in the Claude Security plugin for Claude Code. Its index is `PATCHES.md`, which says which patches are ready, which are set aside and why, and which may clash. The plugin's "Suggest patches" option does not take an attack surface analysis folder, because the analysis writes its own patches.